**Accepting only one exact `marketplace.json`**

An administrator can make Claude Desktop on 3P (third-party deployments) refuse every hosted marketplace manifest except one exact file by recording that file's SHA-256 hash. When the host is public, automatic installation through `auto_install` or `required` depends on the hash being present. The option exists for `url` sources in `allowedPluginMarketplaces`, and the hash goes in the `manifestSha256` field.

```json
{
  "source": "url",
  "url": "https://plugins.example.com/marketplace.json",
  "installationPreference": "auto_install",
  "manifestSha256": "<hash of the accepted file>"
}
```